**Tracing one advisor call from request to response**

Follow a single Python SDK request through the Claude API advisor tool (beta, header `advisor-tool-2026-03-01`). The executor is the model that does the work, and the advisor is the stronger model it consults.

```python
client = anthropic.Anthropic()

response = client.beta.messages.create(
    model="claude-sonnet-5",
    max_tokens=16000,
    betas=["advisor-tool-2026-03-01"],
    tools=[
        {
            "type": "advisor_20260301",
            "name": "advisor",
            "model": "claude-opus-5-6",
        }
    ],
    messages=[
        {"role": "user", "content": "Write a rate limiter in Go with tests."}
    ],
)

print(response)
```

The outer `model` makes `claude-sonnet-5` the executor. The `model` inside the tool entry makes `claude-opus-5-6` the advisor.

**Stage 1: the call.** The executor starts the task and chooses when to consult, as it would with any tool. It emits a `server_tool_use` block with `name: "advisor"`. The block's `input` is empty because the executor contributes only the timing and the server provides the context.

**Stage 2: the advisor pass.** Anthropic runs the advisor server-side as a separate inference pass and quotes the executor's transcript to it. The advisor works under an Anthropic-supplied system prompt, with no tools and no context management.

**Stage 3: the return.** The advice comes back as an `advisor_tool_result` block. The executor gets the advice text alone, and the advisor's thinking is not passed along.

**Stage 4: completion.** The executor resumes generating with the advice in hand. All four stages fit inside one `/v1/messages` request, unless the turn pauses mid-call, in which case your application resumes it with a follow-up request.

The printed response includes the `advisor_tool_result` block in `content`. With `claude-opus-5-6` as advisor, that advice is encrypted: the executor can read it and your code cannot. An advisor of `claude-opus-4-8` gives advice you can read.